# Decision guide: what to load into a Claude Code session, and when

Claude Code's `SessionStart` hook event runs a shell command of your choice, and its matcher decides the occasion. The choice of mechanism depends on what is missing and when.

| Need | Mechanism |
| :- | :- |
| Context lost after the conversation is summarized | `SessionStart` with matcher `compact` |
| Context at every session start | Consider CLAUDE.md instead of a hook |
| Per-directory environment variables for Bash commands | `SessionStart` plus `CwdChanged`, writing to `CLAUDE_ENV_FILE` |

**Claude forgets details in a long session.** Compaction, the summary that frees space when the context window is full, can lose important details. A `compact` hook runs after each compaction, and Claude Code adds the plain text it prints to stdout to Claude's context.

**Claude needs the same background every time.** CLAUDE.md is worth considering before a `SessionStart` hook for context that belongs in every session start.

**Commands need variables.** Tools such as direnv change the environment by directory in your shell, and Claude's Bash tool doesn't follow those changes unaided. The remedy is a pair of hooks in `~/.claude/settings.json`: `SessionStart` with matcher `startup|resume|clear|fork` for the launch directory, and `CwdChanged` with no matcher for each later directory change. Both run this command:

```bash
direnv export bash > "$CLAUDE_ENV_FILE"
```

Claude Code runs `CLAUDE_ENV_FILE` as a script preamble ahead of every Bash command. Each directory with an `.envrc` needs `direnv allow` once before direnv may load it. Projects on devbox or nix substitute `devbox shellenv` or `devbox global shellenv` for `direnv export bash`.